A team lead at a game studio is writing an onboarding checklist. Twelve programmers will use Claude through the studio's Google Cloud account, and he doesn't know which jobs are his and which belong to each programmer.

Setup for Claude on Google Cloud (Google managed), the service in which Google operates the Claude models, falls into three parts:

1. Someone gets the Google Cloud project ready. This happens once.
2. Each person gives their own account access.
3. Each person points the app they use, Claude Code or Claude Desktop, at the project.

The first part goes on the lead's or an admin's list, and the other two go on every programmer's list. For Claude Code, the checklist can end with a clear test: send a message, see Claude Code answer, then run `/status` and confirm that it shows the project ID.